# Recipe: keeping a Managed Agents team cheap after a type change

**Situation.** An agent on Claude Managed Agents (beta) delegates to two workers through the older `coordinator` type. You are moving it to `multiagent_20261001` (not possible on Amazon Bedrock), and the person paying for it has asked to hold costs down.

**What could raise the bill.** The newer type offers dynamic workflows. With them, the agent may write a workflow, which is a program that runs many agents in phases and combines their output, and the server executes that program as a workflow run. A run lives in the background and continues even after the agent has ended its turn or moved to other work. Each agent inside it uses tokens.

**Step 1: state the off switch.** Workflows are on unless the block says otherwise, so write the member out.

```python
multiagent = {
    "type": "multiagent_20261001",
    "subagents": {
        "type": "enabled",
        "predefined_agents": [reader.id, formatter.id],
        "inline_agents": {"type": "disabled"},
    },
    "workflows": {"type": "disabled"},
}
```

**Step 2: send it whole.** Pass this block to one `agents.update()` call in the Python SDK. Switching type discards the previous block, and anything left out reverts to its default, which for `workflows` means enabled.

**Step 3: check in a new session.** Sessions that existed before the update still run on the old block, so they show nothing about the change.

**Step 4: tell the owner.** Say that workflows are off and how to enable them: set `"workflows": {"type": "enabled"}`, add a `system` prompt line on when to start a run, and give the session a budget.